The success criteria of an eval case for a Claude application should let two independent domain experts, shown the same output, reach the same pass or fail decision. A criterion like "write a good summary" admits reasonable disagreement, so scores reflect grader opinion as much as model capability. Cases go wrong in two opposite directions. An under-specified case leaves a required output, filename or format unstated. An over-specified case is a step-by-step recipe that leaves the model nothing to decide.